**Q: Our project's settings have `"fileCheckpointingEnabled": true`. Surely that wins over an environment variable and forces checkpoints back on in Claude Code?**

It doesn't. The environment variable `CLAUDE_CODE_DISABLE_FILE_CHECKPOINTING` is the per-session override that turns off file checkpointing, the snapshots of edited files that `/rewind` restores. Between that variable and the `fileCheckpointingEnabled` setting, "off" always wins: whichever one disables checkpointing, the other can't re-enable it. So if the variable has turned checkpointing off for a session, your `true` has no effect there. The reverse also holds. When the setting has turned checkpointing off, nothing you do with the variable brings it back.